**Q: How do failures show up in MCP `events/poll`? Should I look for per-item errors inside the result?**

There are none to look for. In the MCP Events extension as accepted in SEP-3415 (Final, created 2026-10-05), a failed poll comes back as a standard JSON-RPC error response. The errors are `NotFound`, `Forbidden`, `InvalidParams` and `Unsupported`; polling an event type name that the server has removed, for example, returns `NotFound`. No partial-success model exists, because one `events/poll` request carries only one subscription (an event type name plus its arguments). A client watching several subscriptions has one poll loop for each and handles errors on the request that produced them. For anything changed after finalization, the current MCP specification is the authority.